Brewers using a recipe-management tool want red and green lines showing what Claude altered in a batch file. The developer was about to add a comparison library, but Claude's code execution tool already returns the change. When its text editor sub-tool runs the `str_replace` command, the result type is `text_editor_code_execution_str_replace_result`. It carries `old_start`, `old_lines`, `new_start`, `new_lines` and `lines`, the last of which holds the edit in diff format.

```json
{
  "type": "text_editor_code_execution_str_replace_result",
  "old_start": 3,
  "old_lines": 1,
  "new_start": 3,
  "new_lines": 1,
  "lines": ["-  \"hops_grams\": 40", "+  \"hops_grams\": 55"]
}
```

The tool finds this object in the `content` of the `text_editor_code_execution_tool_result` block, colors `-` entries red and `+` entries green, and labels the change as line 3.